Tomás built a Claude Code plugin that helps his newsroom format election tables. So far he has judged it by trying a few prompts by hand, and he can't say whether the plugin improves the results or Claude would do as well unaided.

`claude plugin eval [target] [options]` measures this. It runs the plugin's eval cases, the test scenarios written for it, and reports scored results. Claude Code runs each case several times in an isolated session with the plugin loaded. By default it also runs the case without the plugin, so the report shows the difference between the two.

From the plugin's directory, Tomás runs:

```bash
claude plugin eval
```

The command requires Claude Code v2.1.269 or later.